A long-running data-analysis agent on the Claude API uses up room with more than user messages and tool results. Claude's reasoning takes space too, and within one assistant turn the reasoning from earlier requests remains in place on every model. The limit that all of this counts against is the context window, so a developer who plans context use for an agent should include thinking in the estimate.